**Old tool results weren't cleared during one request, then clearing worked fine on the next. We changed nothing. Could strict tools be involved?**

They could. On the Claude API, a tool marked `strict: true` has its inputs held to its JSON Schema, but an individual call might still not match, or might name a client tool that is missing from the request. A call like that can affect the remainder of the request: tool result clearing might not run again until your next request, and the same goes for compaction at a token threshold. That fits the pattern you saw. On models later than Claude 5.5 the mismatch can pass with no error, leaving fewer tool calls in the response than you expected, so it is easy to miss.